A bookkeeper relies on an older desktop program that has no integration with anything. He would like Claude to work inside it, but he is uneasy about software clicking around his computer unsupervised.

The feature for this is computer use, which lets Claude interact directly with the screen to open apps, navigate the browser, or run tools. It is in research preview for both Claude Cowork, for knowledge work, and Claude Code, for software engineering.

Anthropic says that when Claude interacts with the screen, it is designed to ask permission before accessing each application. The bookkeeper can see what Claude is doing and stop it at any step. In Cowork, the screen is also the last resort, used after plugins, integrations, and the browser.